TikTok Ads Skills by PaidSync.ai is a plugin listed in the Claude marketplace on claude.com. It bundles six skills for working with TikTok Ads: an account audit, a search for wasted spend, a check of the TikTok Pixel and Events API, a creative fatigue review, a campaign build and a results recap. Its listing offers an "Add to Claude" link for adding the plugin.